**We use single sign-on with self-hosted Claude Managed Agents, and I see `actor_sub` in the agent identity token. Can I log that as "this user approved the tool call"?**

That label would be wrong. With single sign-on, the token for a tool call (the short-lived JWT your server sends to an MCP server) can carry `actor_sub` and `actor_iss`. Those claims name the caller that created the session.

They say nothing about approval of an individual call, since the model chooses each call. A record such as "call made by this agent, in a session created by this caller" matches what the claims mean. Note too that the claims are not guaranteed: the token of a tool listing, for one, can lack `actor_sub`.